`--bare` sessions in Claude Code that ran on an unapproved API key were restricted in two ways in version 2.1.326 (November 16, 2026). Moving such a session to the background was refused in most setups. In addition, the following command exited with an error if the background service lacked the key:

```
claude --bare --bg
```